Aisha teaches a programming course and plans a Claude Code plugin holding several skills for reviewing student exercises. She knows each skill needs its own folder, and she would rather begin from a generated example than guess at the layout.

The `claude plugin init` shell command writes a starter plugin under `~/.claude/skills/`, with a `.claude-plugin/plugin.json` manifest and a root `SKILL.md`. Adding `--with skills` makes it also scaffold a skill under the plugin's `skills/` directory:

```bash
claude plugin init my-tool --with skills
```

Inside `skills/`, a plugin keeps one `<name>/SKILL.md` directory per skill, so Aisha can add more beside the generated one. Those skills are invoked with the plugin name as a prefix, as in `/my-tool:example`. The plugin auto-loads in her next session unless an administrator has blocked skills-directory plugins.